Tool inputs and outputs from Claude Desktop can pass through Anthropic's infrastructure because of a connector choice, separately from the choice of inference provider. In a deployment managed with the Enterprise Admin Console, each tool call goes to a connector that the organization has configured. One such option is hosted by Anthropic, and configuring it routes that connector's inputs and outputs through Anthropic's infrastructure: the remote Microsoft 365 connector.